The workspace login has to be the active `ant` profile before a two-block Anthropic Terraform configuration is run from a terminal against the Claude API. An `org:admin` login to the `admin` profile makes that profile active, so `ant profile activate <profile>` may be needed first. In the beta `anthropics/anthropic` provider, the block with `alias = "admin"` names its own `profile`. The one that follows the active profile is the provider block without an alias.